**Our CLI worker drops a quiet session after a minute, but the Helm deployment hangs on much longer. Why the difference?**

The two start with different idle limits. The idle limit is how long a self-hosted Claude Managed Agents (beta) worker waits on an idle session before finishing with it. Its default is 60 seconds, but the `cma-sandboxes` Helm chart launches its workers with 30 minutes.

| How you run the worker | Setting | Starting value |
| --- | --- | --- |
| `ant` CLI | `--max-idle` | 60 seconds |
| SDK `EnvironmentWorker` | `max_idle` (TypeScript: `maxIdleMs`; Go: `MaxIdle`) | 60 seconds |
| `cma-sandboxes` Helm chart | `sandbox.idleTimeout` | 30 minutes |

`ant beta:worker poll` ignores `--max-idle` when used with an `--on-work` script. Pass the flag to the `ant beta:worker run` command that the script starts.